The proxy component of an MCP tunnel for Claude Enterprise ships under a different image name depending on the version. Someone looking for the proxy in an install built on the research preview's Helm chart 2 should look for `mcp-proxy`. On the current release, the image to find is `tunnel-gateway`. When verifying a current release before an install or upgrade, the proxy's signature check thus applies to `tunnel-gateway`, using the digest from the MCP tunnel releases page rather than from the registry.